**Q: I keep seeing "GA4 Skills" mentioned for Claude. Is that something Anthropic built itself?**

No. GA4 Skills is a plugin listed in the Claude marketplace, and its maker is Surendran B. The listing carries the "Anthropic verified" label, but the credit for making it goes to Surendran B, not to Anthropic. GA4 stands for Google Analytics 4, and the plugin supplies 11 Google Analytics 4 skills intended for use by AI agents. In short, GA4 Skills is an Anthropic-verified marketplace plugin from Surendran B containing 11 skills for agent work with Google Analytics 4.

**Q: I run analytics for an online shop and I'm new to plugins. A colleague told me GA4 Skills handles ecommerce and can also deal with bot traffic and visits coming from AI tools. Did she get that right, and what else is in there?**

She did. The Claude marketplace listing for GA4 Skills, the plugin made by Surendran B, names ecommerce, bot filtering and AI referrals among the areas that its Google Analytics 4 (GA4) skills cover. Four more areas appear in the same description: accurate anomaly triage, matched period comparisons, UTM attribution and experiment impact. That makes seven named areas for a plugin that, according to its listing, provides 11 Google Analytics 4 skills for AI agents. The wording, including the word "accurate" for anomaly triage, is the listing's own description of the plugin.